# Questions and answers: inspecting and editing cost basis adjustments in TRES Finance

These answers describe the GraphQL calls in the tres-cost-basis skill of the TRES Finance plugin for Claude Code.

**How are existing reevaluations listed?**
A reevaluation adjusts the fair market value of inventory lots at a point in time. The `reevaluation` query lists them, and the skill passes it four arguments: `limit`, `offset`, `assetClassId_In` and `ordering: "-timestamp"`.

**What does each result show?**
It gives the `unitPrice`, the `currency`, the asset class and the `isImpairment` flag. A nested `appliedCostBasis` field reports `totalCost`, `revaluedCostAdjustment` and the `internalAccount`.

**Can a reevaluation be changed after it is created?**
Yes, with `updateReevaluation`. It needs `reevaluationId`, `unitPrice` as a Decimal, `timestamp` as a DateTime, `assetClassId` and `currency`, and it returns a `status`.

```graphql
mutation UpdateReevaluation(
  $reevaluationId: Int!,
  $unitPrice: Decimal!,
  $timestamp: DateTime!,
  $assetClassId: Int!,
  $currency: Currency!
) {
  updateReevaluation(
    reevaluationId: $reevaluationId,
    unitPrice: $unitPrice,
    timestamp: $timestamp,
    assetClassId: $assetClassId,
    currency: $currency
  ) {
    status
  }
}
```

**Which query shows spec-ID rules?**
Spec-ID rules tie a disposal to a chosen acquisition lot, and `costBasisSpecIdRule` displays them. Its `outflowSubTransaction_In` argument narrows the results by outflow sub-transaction.

**What comes back for a rule?**
Alongside its `id`, each rule has an `outflowSubTransaction`, a `disposedLotSubTransaction`, an `amountToDispose` and a `priority`.